# Lecture notes: why async results weigh on long prompts

These notes concern async tools on the Claude Messages API, where a slow custom tool call is first answered with `status: "running"` and later receives a late result, a further `tool_result` for that call.

**Context editing exempts async calls.** Tool result clearing, `clear_tool_uses_20250919`, leaves each async call and all its results in place, even once the call has ended. Those results can hold the prompt above an `input_tokens` trigger, the default kind. Every new ordinary result can then cause an older one to be cleared, invalidating the prompt cache each time. Setting `clear_at_least` makes clearing happen in larger batches.

**Measuring the prompt.** Token counting works by the same rules as a Messages request. Three async-specific items are in the total: the wait tool that Claude calls to wait for results, the text that the API adds to results, and any call that Claude still receives after a compaction summary.

**Position protects the cache.** A late result is appended to `messages`, so cached content usually doesn't change. Two situations differ:

- Following an empty response or one left out of `messages`, the cache can be invalidated from the previous result on.
- Directly after a response that ends at a `compaction` block, it can be invalidated from the call's latest result before the block on.

**Time works against the cache.** No request is open while the application holds a wait call, and a wait that outlasts the cache's lifetime loses the cache. The remedy is to resend the previous request, the one that Claude answered with the wait call, with `max_tokens: 0` before expiry. That option isn't open to every request, so confirm that yours can use it.